**My AI coding agent misbehaves and I keep wanting to bolt on more tooling. Does anyone with a real Claude Code project argue for doing something else first?**

Twilio's Michael Carpenter does. His view, formed while building the Feature Factory development system with Claude Code, is that when the AI isn't doing what you want, the answer is almost always "communicate better," not "build more." He gave two examples from the project. Headless sessions, meaning runs with no human in the loop, were wasting money on infrastructure validation, and a different prompt fixed that. When chaos validation needed scope gating, one sentence added to the architect subagent's prompt was the fix. He said the pattern held everywhere in his project.